Yesterday Farid, the IT lead at a furniture manufacturer, refused his staff's request for a connector through the Claude API. This morning he realizes that he also meant to stop anyone from asking again.

He can repeat the Deny Connector Request call, `POST /v1/organizations/connector_requests/{directory_connector_id}/deny`, with the body parameter `block` set to `true`. While the Connector Request (the members' gathered requests for that directory connector) is already `denied`, the call is accepted as a retry. It then sets the Connector Request Block if `block` is true and no block is set yet. An `approved` Connector Request is different: the call returns `400`.

Farid sends `anthropic-beta: ce-connectors-2026-09-16` and an Admin API key with the `write:connector_requests` scope. The beta Connectors API serves Claude Enterprise organizations only, not Claude Platform (Claude Console) organizations or those with HIPAA readiness enabled.